A contributor writing a new helper for the Anthropic Ruby SDK reaches a failure path and is about to invent an exception class, or just raise a generic one with a message. The anthropic-sdk-ruby CLAUDE.md asks for neither. New code reuses the SDK's existing error types, those deriving from `Anthropic::Errors::Error` such as `ConfigurationError` or `APIConnectionError`, rather than adding types or raising bare `StandardError`/`RuntimeError` for SDK conditions. That shared base class is what lets callers rescue the family in one clause.

Two further rules apply to her code. It keeps the original exception as `cause`. It also leaves HTTP-status mapping to `APIStatusError.for`, the factory that picks a subclass such as `NotFoundError` or `RateLimitError` by status, and does not map statuses itself.